A research operations manager at a cancer institute has been asked to plan how Anthropic's tools might be introduced across several labs. He needs one document to begin with, and he wonders whether he can schedule around features described as coming later.

Anthropic's Claude Science product guide is written for this job. It covers which Claude surface, meaning which product in the Claude family, to reach for when. It then goes deep on deploying Claude Science, Anthropic's beta application for life science, inside a research organization, with customer examples and a rollout roadmap.

On future features the guide gives a warning: "Items highlighted as being on Anthropic's roadmap are subject to change and do not represent a commitment." The manager can use the rollout roadmap and customer examples to shape his plan, while marking any item on Anthropic's roadmap as uncommitted so that no lab's schedule depends on it.